**Q: My local MCP server needs a few values from each person who installs it. Do I have to build my own settings screen for Claude Desktop?**

No, Claude Desktop builds that screen for you. When you package the server as an MCP Bundle (`.mcpb`), you include a `manifest.json` metadata file. Define a `user_config` section in that file, and Claude Desktop automatically generates a settings UI for your extension.

Your work is to declare the settings in `user_config`. Users also configure required settings in the installation UI that opens when they install the bundle. The schema for `user_config` is in the user configuration section of the MCPB Manifest Spec, in the `modelcontextprotocol/mcpb` GitHub repository.